**Adaptive thinking: ZDR and HIPAA status?**

*Is Claude's adaptive thinking excluded from zero data retention? And what's its HIPAA status?*

It isn't excluded. Adaptive thinking, the mode in which Claude decides on each request whether to reason and how much, is eligible for zero data retention (ZDR), with restrictions that apply to Covered Models. It is also eligible for HIPAA readiness. The applicable endpoint is `/v1/messages`.

Model support is a separate question. Adaptive thinking is offered on select Claude models, and the list differs between platforms such as the Claude API, Amazon Bedrock, and Claude Platform on AWS. Confirm that your model supports it on the platform you use.